`--scope "org:admin"` is the fallback for `--admin` when signing in to Claude Platform with the `ant` CLI. Use it if `ant auth login --profile admin --admin` fails with `This organization doesn't allow signing in without an API key`. Rerun the sign-in commands with the flag swapped:

```bash
ant auth login --profile admin --scope "org:admin"
export ANTHROPIC_AUTH_TOKEN=$(ant auth print-credentials \
  --profile admin --access-token)
```

The token issued this way has a limit. It can manage your organization, but it can't call Claude.